Between releases of the Zoom Meeting SDK for iOS, methods may move at the category level, and new AI Companion and smart summary handlers may appear. Those are the two changes flagged as drift signals to watch by the iOS Reference Map, a file in the Zoom plugin. That Claude plugin is partner-built and sits in the GitHub repository anthropics/knowledge-work-plugins.